One request, answered both with and without access to a user's work, was the comparison chosen to illustrate why context matters when working with Claude. The segment was also set to explain why the gap between those answers changes what a user can trust. It formed part of the December 18, 2026 live session on connectors, Claude's links to email, calendar, files and chat, that Anthropic and its partner Andela titled "Connectors: put Claude to work in the tools you use every day."